**A project timeline for requesting EFS on Claude Platform**

Review of an application for Enterprise Frontier Safeguards (EFS), a beta offering, can take several weeks, so the work is best planned in order. EFS stays off until Anthropic approves the company, and the program is meant for established organizations that Anthropic can verify from public records. On Claude Platform, applications go through the Verification Portal, Anthropic's site for applying to programs.

1. **Find out whether an application is needed.** Open the Programs page of the Claude Console (platform.claude.com/settings/programs). When **Enterprise Frontier Safeguards** is listed there, the company is already eligible and skips to step 5 of the application process, Finish setup. A company files once, so an earlier application by a colleague rules out a second one. Government agencies are handled differently: each agency files its own.
2. **Test the limits.** The portal can accept an application from an organization that can't use what it asks for. HIPAA readiness being turned on rules EFS out, and some Anthropic access programs can't be combined with it.
3. **Pick the filing organization.** File from the organization where EFS or the data retention exemption will be used. If customers are served from a separate organization, that one files.
4. **Pick the filer.** An individual account can't apply. The filer signs in with a work email address on the company's domain and holds the Organization Admin role in the filing organization and in each organization already linked to it in the portal.
5. **Wait out the review.** If the customer-serving organization filed, nobody opens the portal from the internal organization before approval, because doing so can block the link between the two.
6. **Link the rest.** After approval, link the internal organization and the company's other Claude organizations.